**The Tableau plugin in the Claude marketplace**

Tableau offers a plugin, also called a connector, in the Claude marketplace. The listing names Tableau as its maker and carries Tableau's one-line description of it: "Helping agents see and understand data." A plugin listing of this kind shows who built the plugin, what developer tier it holds, and the named tools that it includes.

The developer tier on the Tableau listing is "Verified." That label refers to the developer: Verified plugins come from developers whose identity Anthropic has verified.

Two groups of tools show how the plugin's tool names are built, each one pairing a verb with the kind of Tableau object it concerns. Four tools concern data sources:

- `list-datasources`
- `query-datasource`
- `get-datasource-metadata`
- `delete-datasource`

Three tools concern workbooks:

- `list-workbooks`
- `get-workbook`
- `delete-workbook`

The two groups overlap in their verbs. Each has a tool beginning with `list`, one beginning with `get` and one beginning with `delete`. The data source group has one verb that the workbook group lacks, `query`, and `query-datasource` is the only tool on the plugin's list that starts with it. The `get` tools also differ in wording. The workbook tool names the object itself, `get-workbook`, while the data source tool names metadata, `get-datasource-metadata`. In both groups the `list` tool uses a plural noun (`datasources`, `workbooks`) and the remaining tools use the singular, and "datasource" is always written as one word inside a tool name.